**Total beginner here. How do I actually get Claude to make me a little desktop app?**

Describe the app you want in a chat with Claude. A plain sentence works as the request, for example:

- "Make a Pomodoro timer that lives in my menu bar."
- "Make a small Mac app that reminds me to stretch every hour."
- "Make a Windows app that renames the photos in a folder by date."

The artifact Claude makes for you can then be installed from Claude Desktop with "Install as app," a beta feature for Mac, Windows, and Linux computers. Operating system features such as a menu bar item or access to your files work only after the app asks and you allow them. Building the app counts toward your plan's usage limits.